**If my agent edits the same note five times, does the platform keep one history record and update it, or what?**

Each edit gets its own record. Claude Managed Agents (beta) captures every mutation in a memory store, the persistent memory that survives across sessions, as a separate immutable snapshot called a memory version. Five edits produce five versions, and each has an ID that begins with `memver_`. The memory itself has a `mem_...` ID.

The `operation` field on a version tells you the kind of change: `created`, `modified` or `deleted`. Your five edits would appear as `modified`. Immutability has one exception: RedactMemoryVersion can clear a version's `content`, `content_sha256`, `content_size_bytes` and `path` while preserving its actor and timestamps.